What goes into a file that declares a Claude API resource? The same body you would send to the create endpoint for that kind. A memory store, for instance, becomes `memory_stores/review-notes.yaml`:

```yaml
name: Review notes
description: Recurring issues and house-style decisions the reviewer has recorded between runs.
```

An environment is likewise a YAML file, placed in `environments/`. A skill is a folder such as `skills/pr-summary` whose root contains `SKILL.md`, and the folder is uploaded as a single bundle. This layout is the one read by `ant apply`, in `ant` CLI 1.30.0 or later.